Each Monday, platform administrator Hugo reviews activity on the self-hosted environment where his company's Claude Code cloud sessions run. The lists are long, and he used to scroll through every row to pick out the few entries in the states he cared about.

The Claude Code 2.1.296 release (October 9, 2026) added a status filter for cloud sessions that replaces the scrolling. It sits on both the Sessions list and the Runners list, on a self-hosted environment's Activity tab in admin settings.

Hugo opens admin settings, goes to the environment's Activity tab, and applies the status filter on either list. Several statuses can be picked at once, so one view can cover all the states he is reviewing without filtering for each in turn.